# Postmortem: an `ant` report that was too long and used the wrong credential

**Summary.** A shell job built on the Anthropic CLI (`ant`) was meant to print the first 20 items from a Claude API list endpoint, using a profile named `reporting`. A profile is a named set of settings and tokens stored on disk. The job printed every item and authenticated with an unrelated API key.

**Cause 1: the wrong limit flag.** The job passed `--limit 20`. That flag sets only the size of each page the server returns, and `ant` fetches further pages automatically. The total is capped by `--max-items N`:

```sh
ant models list --max-items 20
```

**Cause 2: an environment variable outranked the profile.** The job exported `ANTHROPIC_PROFILE=reporting` in a shell that also had `ANTHROPIC_API_KEY` set. `ant` stops at the first credential it finds, and its order begins:

1. `ANTHROPIC_API_KEY` or `--api-key-stdin`
2. `ANTHROPIC_AUTH_TOKEN` or `--auth-token-stdin`
3. the profile named by `--profile` or `ANTHROPIC_PROFILE`
4. Workload Identity Federation environment variables

The key matched at step 1. Starting with `ant` 2.17.0, the `--profile <name>` flag overrides `ANTHROPIC_API_KEY`, `ANTHROPIC_AUTH_TOKEN` and `ANTHROPIC_BASE_URL` for the request, but `ANTHROPIC_PROFILE` still yields to all three. The flag has no effect on `ant beta:worker`.

**Actions taken.**

- We replaced `--limit` with `--max-items`.
- We switched from the variable to `--profile reporting`.
- We pinned the CLI to a version with that flag behavior by ending the install pipe with `sh -s` and the version number. Rerunning the same script with a plain `sh` upgrades to the latest release.

```sh
curl -fsSL https://platform.claude.com/install/ant.sh | sh -s 2.17.0
```

- We dropped the job's `jq` step, since `--transform` accepts a GJSON path and extracts fields from the response directly.